**Q: My understanding is that lead-triage only suggests call times and won't put anything on my calendar unless I say so. Correct?**

Yes, that is right. In Anthropic's Small Business plugin, the lead-triage skill instructs Claude: "Never create calendar events until approved by the user."

What Claude does before approval is propose. If the owner accepts the offer of call slots, the skill has Claude check Calendar for open 30-minute windows in the next two business days, avoid slots within 15 minutes of existing events, and suggest two options per lead. An event may be created only after the owner explicitly approves it. Should Calendar be unavailable, Claude is told to ask the owner for two or three windows they can offer instead of inventing times.